A second-year law student starting at a housing clinic has run through the practice exercises and wants to know what habits to carry into real cases. In the legal-clinic plugin of Anthropic's claude-for-legal repository, the `/ramp` skill is the semester onboarding walkthrough for students, and Part 4 answers this question. It takes about 2 minutes and covers five verification habits: treating every output as a starting point, verifying every citation, checking jurisdiction-specific details, handling `[UNCERTAIN: ...]` flags properly, and a reminder of how supervision works in that clinic. It follows the practice intake, practice draft and research roadmap in Part 3. A student reaches it by running the full walkthrough:

```
/legal-clinic:ramp
```